At a real estate agency, the developer behind a tool that has Claude write property listings wants to move off the API version it was built on, `2023-06-01`. His first idea is to ship the version bump on Monday and fix whatever breaks during the week.

The Claude API upgrade to version `2026-10-21` has three ordered steps, and that plan skips part of them. First, switch to `2026-10-21`. Second, update the code for every breaking change that affects it, and make the code changes that the new SDK or CLI version needs. Third, test the integration against `2026-10-21` before releasing.

The switch and the fixes belong in one release. His listing requests send `temperature`, for example, and under `2026-10-21` a Messages request with `temperature`, `top_p` or `top_k` returns a 400 error, so those parameters must come out in the same deployment.